**Logging or vetting all sandbox tool calls from your client**

A team porting a Claude Agent SDK hook that inspected each bash or file operation needs every built-in tool call to pass through its own code. On Claude Managed Agents (beta), server-side evaluation doesn't give that guarantee, because calls judged safe go ahead and the client is never consulted. That mode is `permission_policy: auto`. The setting that puts each built-in call up for review, as the old `PreToolUse` / `PostToolUse` logic expected, is `permission_policy: always_ask`.